Extensive feature engineering, meaning the design of input signals for a model, is something traditional machine learning models require, and those models often struggle with data that lacks structure. Support tickets can be exactly that kind of complex, unstructured text. A classifier that reads content and context, instead of depending on strict ontological structures, can sort such tickets accurately. Claude's advanced language understanding provides this, which makes Claude a good fit for routing them.